"Anthropic managed" and "Google managed" label two Claude Models on Google Cloud offerings, and they cover different models for Enterprise Frontier Safeguards (EFS), which keeps customers' safety data in a bucket held by the company or the customer. The Anthropic managed offering supports listed models from four families: Fable, Opus, Sonnet and Haiku. The Google managed offering supports only Claude Fable 5.2, 5.1 and 5. On both, EFS for customer traffic is in beta through the Messages API.